**Q: My middleware adds an environment note to the user message just before sending, but the database keeps only what the user typed. Could that explain prefix check failures?**

Yes. On Claude API models with preserved thinking, such as Claude Fable 5.1, a change to an earlier message can invalidate the thinking after it. Your first request contained the user's words plus the note. When you rebuild history from the database, the next request sends that message without the note, so different content now sits in front of the same thinking. The request can then fail the prefix check with a 400 error.

Save any context your code adds together with the message it was added to, and send that stored version on later requests.